Priya, a backend developer, notices that her long Claude Code sessions usually answer quickly. Now and then, though, a single reply drags and costs more than the ones around it. She wants to know which of her habits cause it.

The explanation is prompt caching, which reuses the already processed start of each request (the prefix). Nine actions can make the next request miss part or all of that cache:

- switching models
- changing effort level
- turning on fast mode
- connecting or removing an MCP server
- enabling or disabling a plugin
- denying an entire tool
- compacting the conversation
- accumulating many images
- upgrading Claude Code

The penalty is paid once. One turn is slower and more expensive, and then the new prefix is cached. Priya can avoid most of these actions in the middle of a task.